**What should my loop do for each non-`tool_use` stop reason?**

*I stream Claude API tool input with `eager_input_streaming` and already skip tools unless `stop_reason` is `tool_use`. What happens in the other branches?*

Skipping is correct in all of them, since those stops can leave a `tool_use` block with incomplete input. The recovery step depends on the reason:

| `stop_reason` | Next step |
| --- | --- |
| `max_tokens` | Retry with a higher `max_tokens` |
| `model_context_window_exceeded` | Shorten the conversation |
| `refusal` | Stop |
| `schema_enforcement_failed` | Stop |
| `pause_turn` | Continue the turn without running any tools |

The first two call for different fixes: one changes the output limit on the request, while the other reduces the conversation you send. On `pause_turn` you carry on, but you still execute nothing from that response.